Viktor wrote a regular expression that pulls a sender's name from the first line of each incoming message in a remote session transcript. He worries that it relies on free text.

The Compliance API's remote session messages endpoint (`GET /v1/compliance/apps/sessions/remote/{claude_remote_session_id}/messages`) has a proper attribution field, `delivery`. It is set on a message the session received outside its own turns, with exceptions when the content could not be read, and is null on every other entry. It is a PollEvent, SessionNotice, QueuedNotification or Unknown object. The server recorded every value at delivery and never took one from the message text, whereas the first line is written for people reading the transcript.

An entry holding several events has one text block per event, and `delivery` describes the first event that names a sender. More types may be added, so Viktor should treat an unrecognized `type` as `unknown`.